`egress.clusterCIDRs`, the `cma-sandboxes` Helm chart's list of addresses that Claude Managed Agents sandboxes must not reach, needs the Kubernetes cluster's API endpoint as a `/32`. On GKE this command prints the endpoint's address directly:

```sh
gcloud container clusters describe CLUSTER --format 'value(endpoint)'
```

EKS returns a URL instead, so resolve its host name and add each resulting address to the list:

```sh
aws eks describe-cluster --name CLUSTER --query cluster.endpoint
```